**What happens when the MCP server answers 401 to an agent on a `wag` credential? Do I need to catch that and re-authenticate?**

Anthropic reacts to the 401 for you by requesting a new access token. With workload authorization grants, a beta, by-request part of Claude Managed Agents, the token lifecycle is handled on Anthropic's side and has three triggers:

* A call needs a token for the first time.
* The current token nears expiry.
* The server returns a 401.

Your application has no token to create, store or rotate, so there is no re-authentication code to write. You still need to watch for errors: if Anthropic can't get a valid token, or the MCP server rejects the token, the session reports the failure in its events.